An airline's crew-training assistant sends a long procedures handbook on each call. To feel friendly, the developer starts the system prompt with the trainee's first name, then appends the handbook. Reuse of the handbook between trainees never happens, even though the handbook text is identical.

Prompt caching in the Claude API, which lets repeated request content be served from a cache, works as a prefix match. A change of even one byte anywhere in the prefix invalidates everything that follows it, so the differing name at the top breaks the handbook behind it. The fix in the TypeScript SDK is to keep the opening identical and move the name later:

```typescript
const response = await client.messages.create({
  model: "claude-opus-5-6",
  max_tokens: 16000,
  cache_control: { type: "ephemeral" },
  system: handbook,
  messages: [{ role: "user", content: `I'm ${name}. Quiz me on boarding.` }],
});
```